**In a long session, my agent searched for a tool that it had already found and used much earlier. Is that a bug? I assumed that a discovered tool stays loaded for good.**

That can be expected behavior. In the Claude Agent SDK, tool search loads tool definitions on demand, and a tool that the agent discovers remains in context for the turns that follow, so it isn't searched for on every use. The availability lasts until the SDK compacts the messages in which the agent discovered the tool. Once those messages have been compacted, the agent searches for the tool again the next time it needs it. A repeated search late in a long conversation is consistent with such a compaction having happened in between.